**Telling Anthropic's crawlers not to crawl**

A website owner who wants to send a "do not crawl" signal to Anthropic can use industry standard directives, because Anthropic's bots honor them. This holds for ClaudeBot, which collects potential training content, for Claude-User, which accesses sites when people ask Claude questions, and for Claude-SearchBot, which analyzes content to improve search responses. The place where the bots read and honor these directives is the site's robots.txt file.